# Five questions about streamed replies in the Anthropic Java SDK

**What does streaming change?**
A streaming method such as `client.messages().createStreaming(params)` delivers the Claude API response in pieces called chunks. Your code can act on each chunk the moment it arrives, without waiting for the complete response.

**What comes back on the default, synchronous client?**
You get a `StreamResponse<RawMessageStreamEvent>` from the `com.anthropic.core.http` package. Open it with try-with-resources and read its `stream()`:

```java
try (StreamResponse<RawMessageStreamEvent> streamResponse = client.messages().createStreaming(params)) {
    streamResponse.stream().forEach(chunk -> IO.println(chunk));
}
```

**What comes back on an asynchronous client?**
The return type is `com.anthropic.core.http.AsyncStreamResponse`. You register a callback through `subscribe()`, and it receives the chunks:

```java
client.async().messages().createStreaming(params).subscribe(chunk -> IO.println(chunk));
```

**Can I still end up with a whole `Message`?**
Yes. The helper `com.anthropic.helpers.MessageAccumulator` records events while you process them and builds a `Message` similar to the one the non-streaming API would have returned. `MessageAccumulator.create()` makes one, `accumulate(event)` feeds it, and `message()` returns the result once the stream is over.

**What if my code needs a `BetaMessage`?**
Use `BetaMessageAccumulator`. It accumulates a `BetaMessage` object and is operated the same way as `MessageAccumulator`.

In these snippets, `client` is an `AnthropicClient` and `params` is a `MessageCreateParams`. The SDK runs on Java 8 or later. `IO.println` follows the JDK 25 style, so on an earlier JDK write `System.out.println` in its place.